While debugging a hardware store's purchase-order bot on `claude-opus-5-6`, a developer searches the system prompt for the form-filling instructions and finds only a one-line description. She suspects the instructions never reached the model.

They arrive later in the conversation. Files from an Agent Skill, a folder of instructions and resources, enter Claude's context as tool results. `claude-opus-5-6` issues a Bash call, and the file's text comes back in the result's `stdout`:

```
Tool use: Bash ("cat /mnt/skills/pdf/SKILL.md")
Tool result: {stdout: "...contents of the SKILL.md file..."}
Tool use: Bash ("cat /mnt/skills/pdf/forms.md")
Tool result: {stdout: "...contents of the forms.md file..."}
```

Reading `SKILL.md` does not pull in the files it mentions, so `forms.md` takes its own Bash call. To see what loaded, she checks these tool calls and results. On the Claude API they happen in the code execution tool's container, which Skills require.